While wiring customer billing into a podcast editor, Tomas finds that his very first back-end call is refused. His code logs only the HTTP status, so he is guessing at the cause.

The response body explains it. In Claude Platform OAuth, a Beta Service, the pushed authorization request (PAR) endpoint, `https://auth.claude.com/v1/oauth/par`, and the token endpoint, `https://auth.claude.com/v1/oauth/token`, return errors as JSON with `error` and `error_description`. Tomas should log both fields.

If `error` is `invalid_request`, a required parameter is absent or invalid. Typical examples are:

- no `state`;
- no PKCE challenge (PKCE with `S256` is required on every authorization request);
- a `user_profile_id` that isn't an active user profile in his organization.

He can compare his request with that list, read `error_description`, and fix the parameter before sending the request again.